**Q: I figured our batch jobs could move from Claude Sonnet 5 to Claude Sonnet 5.6 with only a model ID swap. Some ask for very long outputs. Is there a cap?**

There is a cap, so a plain ID swap may not be enough. Limit batch requests to Claude Sonnet 5.6 to 128,000 output tokens. Look through your batch jobs for any request whose output limit is above 128,000 and bring it down to that number or lower.

The step is on the migration checklist for code coming from Claude Sonnet 5.5, Sonnet 5, Sonnet 4.6, or Haiku 5.5. Since you are starting from Claude Sonnet 5, it applies to you, alongside changing the ID to `claude-sonnet-5-6`.